An agent on the Claude API that will need to operate a computer or a browser later in a conversation has to plan for it in `tools`. Those two tools are declared there and then added by reference, because defining them by value inside a system message is unavailable for as long as the feature is in beta. The restriction covers the computer use tool and the browser use tool under the `inline-tools-2026-09-15` header.